Claude is an hour into a refactor in your terminal and you have to leave. Moving that existing Claude Code session into the cloud isn't possible from the terminal, but you can keep it running where it is and carry on from a phone or browser. Entering `/remote-control` in the session turns on Remote Control for exactly this purpose. The same choice applies when a task depends on something only your machine has, because the full local environment remains available. Leave the computer on and the terminal open.